**Decisions that are hard to redo in a Slack data agent**

Access is harder to take back than to extend, and month-old conversations will not be instrumented retroactively. Anthropic's data team therefore recommends fixing the service account's read scope before any agent code is written and recording a structured telemetry event from question one. To test that skills stay fresh, it suggests editing a skill file and checking that the change reaches the agent inside the SLA, whether delivery is by mounted-repo or skills-over-MCP. The advice, published August 13, 2026, concerns deploying Claude Tag for data analytics.